`_create_session_memory`, a method in the Claude Cookbook's Python instant compaction class, generates the first session memory, a summary of the conversation so far. It reuses the main chat's system prompt and places the compaction instructions, held in `SESSION_MEMORY_PROMPT`, in a trailing user message, so the call can share the prompt cache with the main chat. The helper `add_cache_control` puts `cache_control` on the last user message of the history. `MODEL` is `"claude-sonnet-4-6"`.

```python
compaction_messages = [{"role": "user", "content": SESSION_MEMORY_PROMPT}]
response = client.messages.create(
    model=MODEL,
    max_tokens=5000,
    system=self.system_message,
    messages=add_cache_control(messages) + compaction_messages,
)
```